Read-only Claude Tag connectors give Claude a credential that can read from a tool, and they are most useful in combination. One connector exposes one system, while many answers draw on several. An answer that joins the ticket, the deploy, and the error rate, for example, needs all three of those systems connected before Claude can put it together in Slack.